**Qualified ZDR for structured outputs and `strict: true` tools**

Structured outputs on Claude Platform is rated "qualified" for zero data retention (ZDR), and restrictions apply to Covered Models. Under these terms, neither your prompts nor Claude's outputs are stored. The JSON schema is the exception: it is cached, and the cache lasts up to 24 hours since the schema was last used. Strict tool use, enabled by setting `strict: true` on a tool, runs through the same grammar pipeline, so the same retention terms cover it.